# Review Notes on a Hill-Climb Pull Request

A developer improved a Claude-powered support app by hill-climbing, meaning repeated rounds of running a fixed eval and changing the code. The pull request description listed the applied changes like this:

```
- reworded the system prompt
- removed a request parameter
```

**Comment 1: say why.** This report is what gives the user enough trust to merge the diff, and "reworded the system prompt" gives them nothing to judge. Each round's `change.md` file records a one-sentence reason for its change. Copy that reason next to every change now applied to the codebase.

**Comment 2: tag each change.** Use `[REQUIRED]` for a fix to something broken, such as a parameter that errors on the target model. Use `[TUNE]` for a judgment call that raised the score but that the user could reasonably turn down. With tags in place, the user can accept part of the diff. A better version:

```
- [REQUIRED] Removed a request parameter: it errors on the target model.
- [TUNE] System prompt now asks for the order number first: replies were guessing which order was meant.
```

**Comment 3: show it.** Include two or three transcript pairs, each with the same prompt under baseline and under the winner, side by side. For the `[TUNE]` item, pick conversations where the order was ambiguous, since that is the targeted behavior.

**Comment 4: the eval is uncommitted.** Three options exist for the eval and flow directory: commit the eval, commit the eval plus transcripts, or commit neither. Offer them with fresh file and size counts. Committing the eval is the recommended choice, because the team can then re-baseline on the next model without rebuilding it.